In the Clinical Trial Forecast skill, stored as clinical-trial-forecast in Anthropic's anthropics/life-sciences GitHub repository, the claim-extraction step pulls checkable claims out of the forecast report. Its instructions come from a prompt kept in `reference/inline_prompts.md`. The step takes the report from a file. Because the skill's claim checkers may turn to outside sources, every extracted claim is also given a public restatement.